Suppose an MCP server fails while a dynamic workflow run is open in a Claude Managed Agents session (beta). That alone doesn't finish the run, and the same holds for failures of the model or of credentials. Two more things must happen for the run to end: one of the run's threads fails as a result, and the workflow allows that failure to end the run, which is then reported as `program_error`. The dependency failure itself shows up on the failing thread's own stream, as a `session.error` event.